**Q: There are three Cowork-looking toggles when I edit a custom role in Claude Enterprise. What's the difference?**

Each one covers a different thing:

- **Cowork** grants access to Claude Cowork.
- **Cowork in the cloud** lets members run Cowork tasks on Anthropic's infrastructure instead of their own computer, so tasks can keep running across desktop, web, and mobile.
- **Chat and Cowork unified** lets members use the new unified Claude experience, which combines chat and Cowork.

These three are separate capabilities only until your organization's deprecation date for the separate chat and Cowork experience, if it has one. After that date, custom role members with Chat in any of their roles have unified Claude. The date appears in the email sent to your organization's admins.